**Is there a name for making Claude answer from one set body of material? We run a product FAQ bot, and I care about what it says more than how it looks.**

The technique is retrieval, used for contextual consistency. It grounds Claude's responses in a fixed information set, meaning a defined collection of reference text such as your FAQ entries. It suits tasks that need consistent context, and chatbots and knowledge bases are the typical cases.

Anthropic's IT support example for Claude shows the idea at small scale. The prompt supplies two knowledge base entries, one on resetting an Active Directory password and one on connecting to the VPN, and tells Claude to always check the knowledge base first. For your bot, the FAQ entries play that role, so the substance of each reply traces back to the same material.